# Decision guide: where a Claude Code mod keeps and finds data

Mods are plugin extensions that call Claude Code through `$`. Claude Code 2.1.333 (November 30, 2026) added the options below. Choose by what the data has to do.

**The value should track the conversation.** Use `$.state.set` with `lasts: "transcript"`. The value returns when the session is resumed or forked, follows a rewind, and outlives compaction.

**The data should be a row in the session.** Append it with `$.session.append`, using the `name` and `data` fields that the release added, and read it back by name. A named row may have no content. The terminal raises `ui.render` at the row's name and shows one dim line of its text where no mod draws it.

**A write must not replace a newer one.** Use compare-and-set. In `$.store`, read the key with its version, then `set` or `delete` with `ifVersion` to act only while the key stands at that version. For files, `$.fs.stat` returns a `version`, and `$.fs.write` and `$.fs.remove` accept `ifVersion`.

**The mod needs facts about Claude Code itself.** Read the `$.state` values under `plugin: "engine"`: permission mode and rules, MCP servers, terminal focus and loaded plugins. They are read-only.

**The mod needs history.** The two lookups differ by argument:

```js
$.session.messages({ name }) // rows appended under a name
$.session.messages({ id })   // rows of a session
```

With `id`, the running session yields its rows since the last compaction, each with a handle. Reading another saved session of the project works in terminal sessions.